**Q: I'm building a chat feature with Claude on Amazon Bedrock. Each turn I resend the earlier messages plus the new one. Surely Claude recognizes the parts it just read and skips them?**

Not without prompt caching. Suppose your first request says "Summarize this long text" with a document, and Claude replies with a summary. Your follow-up contains that original message, Claude's summary, and a new message asking for a different focus. Claude discarded its preprocessing of the original message (tokenizing, creating embeddings, adding context) when it sent the summary. On the follow-up it has to redo that same work, even though it did it moments earlier. Prompt caching exists to fix this inefficiency by saving the work so that repeated content can reuse it.